**Q: One block or several? Trying to model a Claude web search in my stream state machine.**

Model it as two content blocks, back to back. In a Messages API stream, the call comes first as a `server_tool_use` block named `web_search`, and a `web_search_tool_result` block with the results follows. Anthropic's Claude Opus 5.6 example opens the call like this:

```sse
event: content_block_start
data: {"type":"content_block_start","index":1,"content_block":{"type":"server_tool_use","id":"srvtoolu_014hJH82Qum7Td6UV8gDXThB","name":"web_search","input":{}}}
```

The next block, at index 2, has the type `web_search_tool_result` and includes `"tool_use_id":"srvtoolu_014hJH82Qum7Td6UV8gDXThB"`. That value repeats the call's `id`, so your state machine can store the `id` when the call block starts and match it against `tool_use_id` when the results block begins.